**Questions and answers: values and fields in Claude finetuning on Amazon Bedrock**

The answers below describe the Claude Cookbook tutorial "Finetuning Claude 3 Haiku on Bedrock", published August 19, 2024, which uses Python and `boto3`.

*Does every training example need a system prompt?*
No. In the JSONL dataset (one JSON object per line), `system` is optional. Adding keys of your own is not permitted, though, because extraneous keys are disallowed.

*Can a system prompt be sent when calling the finetuned model?*
Yes. The example invocation body is a JSON string that includes `"system": "JSON Mode: Enabled"` along with `"anthropic_version": "bedrock-2023-05-31"`, `"max_tokens": 1000` and `messages`. Its single user message has the content `[{"type": "text", "text": "What is a large language model?"}]`.

*Which training settings does the job receive?*
Three hyperparameters go into the `hyperParameters` argument of `create_model_customization_job`: `epochCount`, `batchSize` and `learningRateMultiplier`. The example values are 5 epochs, a batch size of 4 and a multiplier of 1.0.

*Are those numbers passed as numbers?*
They are passed as strings, so the argument ends up as:

```python
hyperParameters={
    "epochCount": "5",
    "batchSize": "4",
    "learningRateMultiplier": "1.0",
}
```

*How is the model to finetune identified?*
The `baseModelIdentifier` argument takes a foundation-model ARN.

*Does the ARN in the code match the Claude 3 Haiku of the title?*
It does not. The title names Claude 3 Haiku, while the code sets:

```python
base_model_id = (
    "arn:aws:bedrock:us-east-1::foundation-model/anthropic.claude-haiku-4-5-20251001-v1:0:200k"
)
```

Anyone copying the code should notice that this identifier contains `claude-haiku-4-5-20251001` and the region `us-east-1`.